An export-focused furniture maker has registered its brand in a country whose renewal rules its in-house lawyer has never dealt with. He is loading the portfolio into the `/ip-legal:portfolio` skill from the IP Counsel plugin in Anthropic's claude-for-legal repository and wonders what will happen to that registration.

For an asset whose jurisdiction rules are unknown, the skill tells Claude to add a stub under `custom_rules`, the block of `portfolio.yaml` that holds manually captured rules for jurisdictions that aren't built in. Claude also flags the asset as follows, with a TODO to confirm with the foreign associate:

```yaml
agent_managed: true
```

The reason is that the skill should not compute a date under rules it doesn't understand. The lawyer's next step is to ask the foreign associate about the registration's status and maintenance requirements.